**How to pull QuickBooks and PayPal data in the content-strategy skill**

The content-strategy skill in Anthropic's Small Business plugin gives Claude procedures for two connector failures, one in QuickBooks and one in PayPal.

**QuickBooks: validate before requesting the P&L**

According to the skill, new QuickBooks users often skip the business profile setup, which covers industry and business name. A request for P&L (profit and loss) data then fails, and the connector returns a `profile_info_required` error. The user is left at a dead end and doesn't know what to do next. A pre-flight validation, meaning a check run before the real request, prevents the wasted time:

1. Call `company-info`.
2. If the industry is "Unknown," ask: "I need your industry to pull the right benchmarks. What industry are you in?"
3. Save the answer with `quickbooks-profile-info-update`.
4. Call `profit_loss_quickbooks_account`.

**PayPal: retry once, then offer a choice**

Calling `list_transactions` multiple times in rapid succession, for example while looping through date ranges, may cause PayPal to rate-limit the calls and return 429 errors. Without retry logic, the skill fails mid-analysis when it should degrade gracefully. The prescribed handling is:

1. When `list_transactions` returns a 429 error, wait 30 seconds.
2. Retry the call.
3. If PayPal still blocks it, offer a fallback: "PayPal is temporarily rate-limited. Would you like to switch to QuickBooks/Square, or continue with partial data?"

The QuickBooks procedure runs before any error appears, while the PayPal procedure starts only after a 429 has come back.